**Missing packages in every parallel session**

Rafael builds a booking site for a dental chain and runs several Claude Code sessions side by side, each in its own worktree, meaning a fresh checkout of the repository. Tests in each new one fail at once with missing-module errors, and he keeps typing out how to install packages before any real work begins.

Dependencies aren't installed in a new Claude Code worktree. The remedy is to keep the install command in `CLAUDE.md`, the project instructions file that Claude reads, so Claude can run it in the new checkout. Rafael's project uses npm, so he adds one line:

```text
In a new checkout, install dependencies with npm install.
```

He doesn't put `node_modules` in `.worktreeinclude`, the list of gitignored files copied into worktrees, because that would mean a full copy per worktree.